**Q: Once I give Claude a list of UI tests with computer use, what does it do, in order? And do earlier tests contaminate later ones?**

Computer use lets Claude control a desktop and browser, and on a testing task Claude follows a structured approach:

1. It opens a browser and navigates to your application.
2. It executes each test case step by step.
3. It takes screenshots to verify visual behavior.
4. It refreshes the page between tests to ensure a clean state.
5. It documents results with specific details about what passed or failed.
6. It provides a summary report with actionable findings.

The page refresh addresses your second question, since its purpose is to start each test from a clean state. Read the report afterward and check important results yourself.